Last month Ines installed a handy plugin in her terminal with `/plugin install my-plugin@marketplace`. Now she is writing an automated agent and assumes she has to track down the original repository and copy the files into her project.

That copy isn't required. A plugin installed through the Claude Code CLI can be used in the Claude Agent SDK by providing its installation path. CLI-installed plugins are found under `~/.claude/plugins/`, so Ines looks there, locates the plugin's root directory, and lists it in the `plugins` option with the type `"local"`.

One detail matters when she writes the path: the SDK doesn't expand tilde paths, so she supplies the full absolute location instead of a string starting with `~`. The SDK skips a plugin whose path doesn't exist and the session continues, so she checks the `plugins` list in the init message to confirm it loaded.